**Our MCP tunnel is down to one active certificate. Will the Admin API stop me if I try to archive it?**

It won't stop you. The Claude Admin API's Archive Tunnel Certificate endpoint, `POST /v1/organizations/tunnels/{tunnel_id}/certificates/{certificate_id}/archive`, permits archiving a tunnel's last non-archived certificate. The consequence is that the tunnel rejects MCP traffic from that point until a new certificate is added, since archiving removes a certificate from the set Anthropic trusts for the tunnel and that set is now empty. If the tunnel needs to keep accepting traffic, add the replacement certificate before you archive the old one. This Admin API endpoint is a deprecated beta endpoint, superseded by `/v1/tunnels` on the Claude API.